Event ID 1000 in Windows Event Viewer marks an application crash. When an Office app closes during a Claude for M365 session, an administrator can open Event Viewer, select Windows Logs, then Application, and look near the time of the problem for events from `EXCEL.EXE`, `POWERPNT.EXE`, `WINWORD.EXE`, or `OUTLOOK.EXE`. Microsoft Learn puts it this way: "The Event ID 1000 with the Error level is the actual application crashing event." The entry also names the faulting module.